**Does uvicorn run my cleanup the instant SIGTERM arrives?**

*I assumed so. I'm hosting a webhook-triggered Claude Managed Agents worker in Python, with a `shutdown()` coroutine that cancels in-flight work tasks.*

Not immediately. uvicorn does run the ASGI lifespan shutdown on SIGTERM, but it first lets open requests finish. That matters for a self-hosted worker (beta) built like Anthropic's sample handler, which keeps the webhook request open until the queued work completes. Set uvicorn's `--timeout-graceful-shutdown` option to bound that wait.

The place to await `shutdown()` is your host's shutdown hook. In FastAPI, that is the code after `yield` in the lifespan function. From there, the cancelled work items can upload changed memory files and remove their store directories before the process exits.